**What fixes an offering's audience and profile count**

The set of customers a Claude-based offering may serve, and the number of user profiles it requires, both follow from one decision made up front. That decision applies when your customers (end customers) receive Enterprise Frontier Safeguards (EFS) or, on certain models, zero data retention (ZDR). You decide whether those customers can instruct Claude freely and receive unrestricted results, or whether your product reliably limits one side or both. The first case is called a promptable offering, and the second a non-promptable offering.